**Annotated listing: one Claude API request with adaptive thinking, line by line (Python SDK)**

Adaptive thinking lets Claude decide whether a request deserves reasoning and how much. This script asks a scheduling question with it enabled.

```python
import anthropic

client = anthropic.Anthropic()
prompt = "Three shifts overlap by two hours each. How many staff cover a full day?"

response = client.messages.create(
    model="claude-opus-5-6",
    max_tokens=16000,
    thinking={"type": "adaptive"},
    messages=[{"role": "user", "content": prompt}],
)

for block in response.content:
    if block.type == "text":
        print(block.text)
```

**The `model` line.** These models support the feature: claude-opus-4-6, claude-opus-4-7, claude-opus-4-8, claude-opus-5, claude-opus-5-5, claude-opus-5-6, claude-sonnet-4-6, claude-sonnet-5, claude-sonnet-5-5, claude-sonnet-5-6, claude-haiku-5-5 (the sole Haiku entry), claude-fable-5, claude-fable-5-1, claude-fable-5-2, claude-mythos-preview, claude-mythos-5, claude-mythos-5-1 and claude-mythos-5-2.

**The `thinking` line.** Some models think by default, and others answer straight away unless asked to think. Sending `{"type": "adaptive"}` switches thinking on for the second group and is equally valid for the first, so one request shape serves both.

**The `prompt` variable.** The input drives how much reasoning happens. Claude judges how complex it is and whether reasoning would make the answer better. One test at default effort recorded 0–6 thinking tokens for a question about a capital city and 90–163 for a pricing problem with two options. A plain factual question may come back with no thinking block.

**The loop.** Text blocks are selected by `block.type` instead of by position, which works whether or not a thinking block is present. Raising effort does not remove the need for this check. Effort, the setting to choose first, is the main control over how often and how deeply Claude thinks, yet no level among `low`, `medium`, `high`, `xhigh` and `max` promises a thinking block.